Developers looking for working Zoom Video SDK code on Linux can pick a sample by goal. For capturing raw audio and video, the repository is `zoom/videosdk-linux-raw-recording-sample`. For a user interface built on Qt6, it is `tanchunsiong/videosdk-linux-qt-quickstart`, and for one built on GTK3, it is `tanchunsiong/videosdk-linux-gtk-quickstart`. All three are the samples referenced by the Zoom plugin's `video-sdk/linux` skill in anthropics/knowledge-work-plugins.